**Post-rotation, what's the minimum check that covers the whole Access Transparency history? We run a home-grown verifier.**

Two verifications are enough for the transparency log (beta). Verify one checkpoint signed by the new key, then verify a consistency proof (evidence that the log only grew) leading to it from your saved checkpoint. A checkpoint commits to the entire history, so the pair also covers every earlier entry.

How your verifier learns the new key depends on its design. One that pins the published fingerprints must have the new fingerprint and its switch date before that date arrives. One that holds the verifier key set locally fetches the set again on encountering a signature whose key hash it does not hold.